A software architect at a logistics firm has to recommend a foundation for an internal coding agent, and she wants to know what tipped the decision at a company that already shipped one.

When CircleCI selected Claude to power Chunk, its autonomous CI/CD maintenance agent, the deciding factor was the developer experience of the Claude Agent SDK, a collection of tools that helps developers build agents on top of Claude Code. The SDK offered a clean, well-documented interface that made it fast to build. MCP integration was a second benefit, because it meant connecting to existing development tools without coordination overhead. CircleCI's team also found that Claude's security posture met its enterprise requirements, and the team rated Claude the strongest general-purpose model available. Those two judgments are CircleCI's own.